**If Claude in Excel spots an error, will it just overwrite my numbers? That worries me.**

It won't fix the problem until you say so. When Claude in Excel finds an issue in a workbook, it shows you what is wrong, lays out the math, explains the fix it recommends and tells you what will change. Then it waits for your confirmation before modifying anything. A short reply is enough to approve the fix:

```
Yes, go ahead.
```

That pause lets you verify the logic before any data is touched. If Claude flags a reconciliation gap in a revenue model, for example, you can check its calculation first and approve the change only when you agree with it.